**Self-check quiz: unfinished and failed calls to the Claude Messages API (Python SDK)**

`stop_reason` is the field in a successful response that says why Claude stopped generating. Try each question before reading its answer.

**1. A code execution turn writes a CSV file and then returns `pause_turn`, meaning that the server-side tool loop reached its iteration limit. Your continuation omits `container`. Is the file available?**
No. The request starts a new container and the earlier files are lost. Save the ID and send it on the next `client.messages.create(...)` call as `container=container_id`:

```python
if response.container:
    container_id = response.container.id
```

**2. You enabled Resumable Messages (beta), and your continuation after `pause_turn` gets a 400 error. What should you check first?**
Check for the resumption token. With the feature enabled, the token continues the paused response, and a continuation that lacks it can be rejected with a 400.

**3. How does that 400 reach your Python code?**
It arrives as an error, not as a stop reason. Failed requests have 4xx or 5xx status codes and carry error details. Catch `anthropic.APIStatusError as e` and read `e.status_code`. The same handler covers 429 (rate limit exceeded) and 500 (server error).

**4. A strict tool use response from a model later than Claude 5.5 has `stop_reason` `schema_enforcement_failed`, but one of its tool calls looks fine. May you run it?**
No. The value means that the output didn't match your schema. Discard the entire response and leave its tool calls unexecuted.

**5. A report stops at `max_tokens`. Is labelling it as truncated all you can do?**
No. For output cut off by token limits or the context window, you can append a notice, or you can continue generating from the point where the response ended.